The founder of a small bookkeeping startup has run a sample AI agent and now asks what comes next. It knows nothing about her invoices, and she half expected the sample to dictate how she should extend it.

The sample is the `agents` project in anthropics/claude-quickstarts, and it leaves those decisions to her on purpose. Its README says: "We remain deliberately unopinionated - this backbone simply gets you started with fundamentals."

The README does name three directions a developer can take from that foundation: adding domain-specific tools, optimizing performance, or implementing custom response handling. For the founder, domain-specific tools would mean tools written for bookkeeping work, and custom response handling would mean her own code for what happens to the agent's replies. The design of each is hers to choose.